**Q: Coming from the Messages API to Managed Agents. Where does the advisor's token limit go there? I used to rely on the request's `max_tokens`.**

That request-level `max_tokens` never bounded the advisor. The advisor tool (beta) lets your executor model consult a more capable advisor model mid-generation, and the advisor's output, its largest cost driver, falls outside the top-level `max_tokens` of a Messages API request. A hard bound requires a second `max_tokens`, placed inside the `advisor_20260301` tool definition in `tools`.

Managed Agents has no equivalent. There you set `advisor` in the agent's `multiagent` block, and that setting offers neither a `max_tokens` nor a `max_uses` option. The per-call token ceiling is something you configure through the Messages API tool definition.